A marketing agency has used Claude for a long while but turned on the Compliance API only last week. A developer building a usage timeline queries the Activity Feed for last quarter and finds it empty. He suspects that his date filters are wrong.

The filters are probably fine. Activity recording is not retroactive: it begins when the Compliance API is first enabled for the organization, and activity from before that moment is not backfilled. His timeline should start at the enablement date.

One exception can put older records in the feed. If the organization is enrolled in Access Transparency, Access Transparency events are recorded even while the Compliance API is off. An enrolled organization can therefore see some of these events dated before first enablement. His loader should accept such records without reading them as a sign that other earlier activity is available.